An Agent Skill does not get Claude's context window to itself. The context window holds everything Claude needs for a request, and a Skill's content sits there beside four other things:

- the system prompt
- the conversation history
- the metadata (name and description) of other Skills
- the user's actual request

Because the space is shared, Anthropic's authoring guidance for Agent Skills calls the context window a public good, and Skill authors are expected to spend it sparingly.